Before each command against the review workspace, a developer of a grant-application helper saves his exported Claude key, unsets it, runs the command, and exports the key again. With the latest version of the `ant` CLI, one flag replaces that routine:

```bash
ant --profile review models list
```

When `--profile` is passed and no key or token is piped to the command, API requests ignore `ANTHROPIC_API_KEY` and `ANTHROPIC_AUTH_TOKEN`, so both can stay set. The requests also drop any `Authorization` or `X-Api-Key` line in `ANTHROPIC_CUSTOM_HEADERS`, the variable for custom headers.

The flag is what makes the difference. Naming the profile with `ANTHROPIC_PROFILE`, or making it the active profile, leaves the exported key or token in charge. The flag affects the host too: requests under `--profile` ignore `ANTHROPIC_BASE_URL`.